A logistics firm prototyped its agent's note-editing tool in Python and is porting it to Go. Translating the method names literally doesn't work: the developer can't find `Create` or `Retrieve`.

For memory stores, the beta Claude Managed Agents feature that persists notes (memories) across sessions, each SDK spells the create, update and retrieve operations its own way. Go calls them `New`, `Update` and `Get`.

| Language | Methods |
|---|---|
| Python, Ruby | `client.beta.memory_stores.memories.create()`, `.update()`, `.retrieve()` |
| TypeScript | `client.beta.memoryStores.memories.create()`, `.update()`, `.retrieve()` |
| Go | `client.Beta.MemoryStores.Memories.New()`, `.Update()`, `.Get()` |
| C# | `client.Beta.MemoryStores.Memories.Create()`, `.Update()`, `.Retrieve()` |
| Java | `client.beta().memoryStores().memories().create()`, `.update()`, `.retrieve()` |
| PHP | `$client->beta->memoryStores->memories->create()`, `->update()`, `->retrieve()` |
| Rust | `client.beta().memory_stores().memories().create()`, `.update()`, `.retrieve()` |
| CLI | `ant beta:memory-stores:memories create`, `update`, `retrieve` |

Go and C# share the capitalized prefix and the `Update()` name, but differ on the other two operations.